Archive Tunnel Certificate, an endpoint of the Claude API's research-preview Tunnels API, accepts three Anthropic headers. `anthropic-version` and `anthropic-workspace-id` are each optional strings. `anthropic-beta` is an array of beta names, typed as an optional array of `AnthropicBeta`, but the Tunnels API requires it to include `mcp-tunnels-2026-06-22`, so in practice it has to be sent:

```
anthropic-version: 2026-10-21
anthropic-beta: mcp-tunnels-2026-06-22
```